A researcher on Claude Max bought extra credits directly from Anthropic during a busy month and has not used them all. Her lab now wants her to create a shared plan for the group, and she is trying to use up the balance first, assuming that it will vanish with the switch.

She doesn't have to spend it down. When a user upgrades in place from Claude Pro, Max, or Ultra to the Team plan, any unused credits bought directly from Anthropic are refunded.

The condition is where the purchase was made: the refund covers credits bought directly from Anthropic. If her Max subscription was also bought directly, it is cancelled automatically during the in-place upgrade, and she receives a prorated refund for the unused portion of its billing period as well.